The AI Fluency Framework is the model of human-AI collaboration taught in the Claude Academy course "AI Fluency: Framework and Foundations". It consists of four core competencies, known as the 4Ds. Delegation is deciding what work to do with AI and what to do independently. Description is communicating effectively with AI. Discernment is evaluating AI outputs and behaviors. Diligence is ensuring that the collaboration with AI is responsible.